**Tracer provider built. How do I make it global? (PHP, Claude API)**

*I have `$tracerProvider`. I want the Anthropic PHP SDK to use it app-wide.*

Register it through the builder on `OpenTelemetry\SDK\Sdk` and finish the chain with `buildAndRegisterGlobal()`:

```php
use Anthropic\Client;
use OpenTelemetry\API\Trace\Propagation\TraceContextPropagator;
use OpenTelemetry\SDK\Sdk;

Sdk::builder()
    ->setTracerProvider($tracerProvider)
    ->setPropagator(TraceContextPropagator::getInstance())
    ->buildAndRegisterGlobal();

$client = new Client();
```

The Anthropic client in this setup is a plain `new Client()`, with no tracing options passed to it. Keep the `setPropagator(...)` line, since OpenTelemetry for PHP registers no propagator when it is built in code. Run the whole block before the first Claude API call that should be traced, because the provider has to be registered by then.